**Any cap on hooks from skills in Claude Code?**

Yes, since Claude Code 2.1.304. There are two limits, both counted per session: at most 1,024 hooks and at most 16,384 matcher characters.

The limits apply per source and not per individual skill. A source here means a repo, your own folder, or a plugin. All the skills that come from one of those share the same allowance, so the skills in a single plugin together can register up to 1,024 hooks and 16,384 matcher characters in a session, and the skills from a repo or from your own folder are counted as their own sources.